**Self-check exercise: accept or reject these browser toolset requests**

Each item describes a Messages API request that declares the Claude API's browser use tool, a client toolset with the type `browser_toolset_20260801`. Its member tools are adjusted through `configs`, an object keyed by member name. Decide whether the API accepts the request, then read the answer. Every rejection is an `invalid_request_error`.

**1.** The entry is `{"type": "browser_toolset_20260801", "name": "browser"}`.
*Rejected.* The entry takes no `name`. It likewise refuses `strict: true`, `input_examples`, and a code execution caller in `allowed_callers`, none of which client toolsets support.

**2.** `defer_loading` is set at the top level of the entry.
*Rejected.* The field is allowed only inside a member's `configs` value.

**3.** `configs` gives two enabled members different `defer_loading` values.
*Rejected.* The field is in the right place, but enabled members must not differ on it.

**4.** `configs` is `{"zoom": {"enabled": false}}`.
*Accepted.* The key is a member name, `enabled` is one of the two permitted fields, and other members stay on.

**5.** `configs` contains the misspelled key `screenshoot`.
*Rejected.* Keys must be member names. An extra field in a member's value fails too, as does a `configs` that disables all members.

**6.** `tool_choice` has type `tool` and names `screenshot`.
*Rejected.* That type can't target a member, nor `browser`.

**7.** A shared HTTP client adds the `fine-grained-tool-streaming-2025-05-14` beta header to the request.
*Rejected.* The header can't accompany the browser toolset.

**8.** `tools` lists the toolset twice so that two browsers can be driven.
*Rejected.* A request holds a single browser toolset entry, and no other tool in it may be named `browser`.